# Troubleshooting tool blocks, file ids and web search in the Claude API Java SDK

These entries cover non-beta requests made with `client.messages()` in Java.

## `cannot find symbol` on `.input()`

**Cause:** neither `ToolUseBlock` nor `ServerToolUseBlock` defines `.input()`. Code adapted from the beta path can hit this, since `BetaToolUseBlock` does provide `.input(MyInput.class)`.

**Fix:** go through `._input()` and convert. With `toolUse` as the block, either form works:

```java
toolUse._input().convert(Map.class)
toolUse._input().convert(MyInput.class)
```

For the typed form, declare `MyInput` as a record, or annotate its fields with `@JsonProperty`.

## The id of a generated file cannot be found

**Check:** files produced by code execution are identified several levels down in a content block. Begin at `block.bashCodeExecutionToolResult()`. Calling that result `r`, continue with `r.content().bashCodeExecutionResultBlock()` and then `.content()`. Every item in that content exposes `.fileId()`.

**Also check:** the bash result is one of two accessors to look at. A loop over the blocks should examine `block.codeExecutionToolResult()` as well.

## Unsure whether the web search class fits the deployment

**Check:** two dated classes exist, and the right one depends on model and host. `WebSearchTool20260318`, imported from `com.anthropic.models.messages`, includes dynamic filtering and is meant for Claude 4.6 and later models, a group that covers Fable and Mythos.

**Fix:** switch to `WebSearchTool20250305` in any of three cases: the model is older than that, the application runs against Vertex, or it uses a Foundry deployment hosted on Azure.